Ines, a studio manager at an architecture visualization firm, needs to staff a rush job next week. She wants to know who is already booked, who is away, and whom a particular 3D artist reports to so she can ask the right person. The Productive connector for Claude covers both questions. Under resourcing, it can view team bookings, time off and service allocations. Under people and organization, it can look up people, teams, roles and reporting structure. The listing describes these two areas in terms of viewing and looking up, so Ines asks Claude to show next week's bookings and time off from her Productive workspace, then asks who the artist's manager is.